`CRAWL.md` in the fraud-detection skill of Anthropic's healthcare repository holds the full procedure for re-discovering a state's Medicaid policy documents. The skill's REFERENCE-DATA.md points to it for the case where a fetch has failed and the `index` URL in the state's config is dead as well. The short version is to web-search `<state> Medicaid provider manual`. That works because the agency domain, such as health.ny.gov, tmhp.com, ahca.myflorida.com, mmis.georgia.gov or hca.wa.gov, is stable even when paths move.